`client.beta().messages()` is the entry point for beta Messages features in the Rust SDK for the Claude API (the SDK is itself in beta). It takes the types in `anthropic::types::beta::messages`. Most of them carry a `Beta` prefix, as `BetaMessageParam` does. `MessageCreateParams` is an exception with no prefix, so import it from the beta module instead of `anthropic::types::messages`.

```rust
use anthropic::types::beta::messages::{BetaMessageParam, MessageCreateParams};

let params = MessageCreateParams::new("claude-opus-5-6", [BetaMessageParam::user("Hello")], 16000);
let message = client.beta().messages().create(params).await?;
```